**Q: So as soon as I approve this On-Call Kit request, Claude starts paging our engineers at 3 a.m.?**

No. The template admin message in the On-Call Kit's TAG-SETUP.md says nothing will act autonomously: it describes the kit as propose-only and says everything is read-only. Paging stays off until after a two-week shadow period, which the team and the Claude org Owner review together. During that shadow period Claude only posts drafts to a review channel, and humans run on-call as usual. The same message asks that the pager connection read incidents only, with no paging permission yet.